**How many items were on the Claude Code GitHub Action's road to 1.0, and are any crossed off?**

Eight items appear under the heading "Path to 1.0" in the Claude Code GitHub Action roadmap, the ROADMAP.md file in anthropics/claude-code-action, and two of them are struck through. One is the ability to see GitHub Action CI results, and the other is support for triggering @claude from bot users. The six without a strikethrough are cross-repo support, the ability to modify workflow files, support for `workflow_dispatch` and `repository_dispatch` events, the ability to disable commit signing, better code review behavior, and customizable base prompts.